Per-workspace rate limits have their own read in the Claude Admin API, nested under workspaces and separate from the organization-wide list. Code parsing the result on API version `2026-10-21` should read `group.type`, because the older `group_type` field is dropped silently. The CLI command is `ant beta:organization:workspaces:rate-limits list`, the Python SDK method is `client.beta.organization.workspaces.rate_limits.list(workspace_id)`, and the underlying HTTP request is `GET /v1/organizations/workspaces/{id}/rate_limits`.